**Does span nesting work for session events, or just `messages.create`?**

*I thought only Messages calls could sit under my OpenTelemetry spans. My TypeScript app sends user messages to a session through the Anthropic SDK's beta namespace. Can that be nested too?*

It can. Await `client.beta.sessions.events.send` within the `startActiveSpan` callback, passing the session's ID and an `events` array:

```typescript
import { trace } from "@opentelemetry/api";

const tracer = trace.getTracer("my-service");

await tracer.startActiveSpan("summarize_issues", async (span) => {
  try {
    await client.beta.sessions.events.send(session.id, {
      events: [{ type: "user.message", content: [{ type: "text", text: "Summarize the open issues" }] }],
    });
  } finally {
    span.end();
  }
});
```

`client` is your Anthropic client and `session` is an existing session. The `summarize_issues` span then holds the SDK span for the send, and the API span sits inside that.